Getting a batch of blockchain wallets or exchange accounts into Tres Finance from Claude Code is the job of a dedicated skill. A user might say they want to import wallets, upload wallet addresses, ingest wallets or connect exchanges, and they may supply a spreadsheet (CSV or Excel) or enter the details manually. All of these requests are meant to trigger tres-wallets-upload, which ships with the TRES Finance plugin in the GitHub repository anthropics/claude-plugins-community.